Old versions and delete markers keep a prefix from counting as empty when a Claude Platform organization gets ready to delete the storage destination for its Amazon S3 bucket in the Enterprise Frontier Safeguards (EFS) beta. Suppose some objects are still under `slab/` or `media/` a few days past the end of the last data's retention period. Each manual removal then starts a wait of at least 3 days for the lifecycle rules to clear what it leaves behind. Send those manual removals as deletes that carry no version ID.